**Will turning on source passages break a zero data retention setup?**

*In principle, if a workload has to run under zero data retention, does asking Claude to point back to the documents rule that out?*

It doesn't. The feature you're describing is citations, where Claude returns the exact passages from your documents that support each claim in its answer. Citations are eligible for zero data retention (ZDR), so a workload bound to ZDR can use them. One qualification comes with that eligibility: restrictions apply to Covered Models. Before relying on ZDR for cited answers, confirm whether the Claude model you plan to call is a Covered Model and what the restrictions mean for it. The eligibility applies to the Messages API endpoint, `/v1/messages`.